**Should I wait for the old bucket to empty out before treating it as retired?**

*We moved our Enterprise Frontier Safeguards (EFS) workspaces to a new Amazon S3 bucket, and the previous one shows Draining.*

Emptiness isn't the test, since some objects stay in the bucket even at the end. In EFS (beta), whether you moved or stopped using customer-owned storage, keep the old bucket and Anthropic's access to it until both of these are true:

- Everything in it is past the retention period.
- It's no longer listed under **Storage destinations** in the Claude Console.

**Draining** means no workspace uses the bucket now, but one did. During that status, leave five things in place: the bucket, its versioning, its lifecycle rules, its KMS key, and its IAM roles.